**Q: I was told every MCP Registry listing needs a `packages` entry and has to pass package ownership verification. My server is only hosted at a URL and I have no package. Do I have to make one?**

No, that advice doesn't apply to a remote-only server. In the MCP Registry (currently in preview), a server whose `server.json` has only the `remotes` property, which lists hosted endpoints, does not need a `packages` entry. With no package in the listing, package ownership verification does not apply.

A different check still happens. When you publish, the Registry verifies through your authentication method that you control the namespace in the server `name`. Your remote server must also be publicly accessible at its specified URL.